# How to install Claude for Financial Advisors and find its project documents

Claude for Financial Advisors is a plugin from Anthropic that gives financial advisors ready-to-run workflows for Claude Cowork. Its files live in the GitHub repository anthropics/claude-for-financial-advisors.

**Step 1: Confirm that you are in the intended audience.** The plugin's disclosure carries the heading "For Financial Professional Use Only". It says the plugin is intended only for appropriately licensed, registered, authorized or approved firms and financial professionals. Anthropic describes what it provides as an AI-powered technology service that assists those professionals with research, analysis, information retrieval, issue identification, and the preparation of drafts, summaries, presentations and other work product.

**Step 2: Run the two installation commands in order.** The marketplace command comes first, and the install command follows it.

```
claude plugin marketplace add anthropics/claude-for-financial-advisors
claude plugin install claude-for-financial-advisors
```

**Step 3: Learn which file answers which question.**

- CONTRIBUTING.md explains how the plugin is put together and lists the design rules to keep if you fork or adapt it. It also covers the CLA (contributor license agreement) requirement, in case a pull request is ever reviewed.
- SECURITY.md is the file to consult when reporting a security vulnerability.
- LICENSE holds the Apache License, Version 2.0, under which the repository is released. The copyright notice reads "Copyright 2026 Anthropic PBC."

**Step 4: Set expectations about support.** The repository is not actively monitored. Its README labels it a reference implementation, says it is not accepting contributions, and notes that issues and pull requests may not receive a response.